**Q: I'm new to Claude Code. Whenever I ask it to dig through logs or search the repo, my conversation fills up with output I never look at again. Is there a way to keep that stuff out?**

Yes, hand that work to a subagent. In Claude Code, a subagent is a specialized AI assistant that handles a specific type of task. It does the work in its own context and returns only a summary to your main conversation, so the raw search results, log lines and file contents stay out of it.

The signal to use one is the situation you describe: a side task that would flood the main conversation with material you won't reference again.